An IT administrator is preparing laptops for a group of new testers. She has to know in advance what software and accounts they need, which address their assistants will contact, and how they will log in.

The compatibility table in the TestDino Plugins README answers each point for the TestDino MCP server, the service that connects AI agents to TestDino test data:

| Component | Requirement |
| --- | --- |
| AI agent | Any MCP-compatible client |
| TestDino account | Workspace access with a project |
| Transport | Remote MCP over HTTPS (`mcp.testdino.com`) |
| Authentication | OAuth 2.1 (sign in with your TestDino account) |

So each tester needs an MCP-compatible client and a TestDino account that has workspace access with a project. Their agents connect over HTTPS to `mcp.testdino.com`, and the testers authenticate through OAuth 2.1 by signing in.